`/matter-update` is a skill in the litigation-legal plugin (the Litigation Counsel Plugin) of Anthropic's GitHub repository anthropics/claude-for-legal. It appends a dated event to a matter's history file and refreshes that matter's row in the log. The skill captures new developments, status changes, risk re-assessments, deadline shifts and settlement authority changes. Its frontmatter declares the arguments as a slug, which identifies the matter, followed by a short description of the event:

```yaml
name: matter-update
argument-hint: "[slug] [brief event description]"
```